**Cleaning up a mailbox, and undoing it**

After a long leave, a project manager faces hundreds of messages. She wants Claude to tag what matters, clear out the noise and prepare replies, but she worries about losing a conversation she needs.

With write tools enabled, Claude's Microsoft 365 connector does this under the `Mail.ReadWrite` permission:

- Drafts: `outlook_create_draft`, `outlook_create_reply_draft`, `outlook_create_reply_all_draft`, `outlook_update_draft`, `outlook_delete_draft`
- Deleting and restoring: `outlook_trash_thread`, `outlook_batch_delete_messages`, `outlook_untrash_thread`
- Adding or removing categories: `outlook_modify_labels` (one message), `outlook_modify_thread_labels` (a thread), `outlook_batch_modify_labels` (multiple messages)

Trashing a thread, batch deleting and deleting a draft all move items to Deleted Items. If Claude trashes a conversation she wanted, `outlook_untrash_thread` restores it from that folder. Drafts can't include attachments.